**Does "may have a comment that couldn't be loaded" tell me which attestations have comments?**

No, you can't use it as a marker. On the Security posture page in claude.ai, the message "This attestation may have a comment that couldn't be loaded." appears on every attestation, both those with a comment and those without one.

It says nothing about your permissions either. The message does not depend on your role, and an Owner might see it just as any other member might. The first thing to do is reload the page and try again. Don't clear an attestation to get rid of the message, because that irreversibly deletes any comment it has and might leave the message in place.